**Full access to the computer**

Full access to the computer is a beta organization setting for Claude artifacts installed as apps, in Organization settings > Artifacts on Team and Enterprise plans. Turning it on lets an installed app ask to run programs and to read, change, or delete files without asking each time. It requires Install as app. The default is off on both Team and Enterprise plans, and K-12 organizations can't turn it on.